**Carrying long-running work into a fresh Claude Tag conversation**

A grant writer named Tomás wants to keep drafting a proposal, but Claude Tag (Claude working inside Slack) has told him "This conversation is too long for me to process." He worries that moving on means explaining the whole project from scratch.

The fix is to start a new Slack thread. To give Claude a running start, he can paste a summary of where the previous thread left off, such as the sections finished and the ones still open. The summary is optional.

If Tomás were talking to Claude in a direct message, the wording would differ. In a DM the message ends with "Click *New Chat* in the top right to start a fresh session" instead of asking for a new thread, so he would click **New Chat** there. Retrying in the overlong conversation can't work.